The two-phase WebSocket design of Zoom RTMS, in which a signaling connection handles control and a media connection carries data, is identical for all RTMS products: meetings, webinars and Video SDK sessions. The Zoom plugin's RTMS reference in anthropics/knowledge-work-plugins names the only difference, which is the initial webhook event name and the ID field in the payload. Once a client is connected, the signaling and media protocols are the same for every product.